# Postmortem Exercise: One Shared Config, Three Failing Routes

*An illustrative scenario for teams using the Claude API Java SDK.*

**Setup.** A ticket-routing service read its model id and its thinking configuration from separate settings. Thinking is the reasoning Claude does for a request, and effort is a level set through `OutputConfig`. After the model ids were updated, three routes began returning HTTP 400.

**Route 1: tagging, now on Claude Sonnet 5.6.** It sent `ThinkingConfigDisabled`. Thinking cannot be turned off on Sonnet 5.6, Claude Opus 5.6 or Claude Opus 5.5: the disabled config is rejected at every effort level, and so is a thinking budget. The fix was to remove `.thinking(...)`. Sending `ThinkingConfigAdaptive` would have been equivalent.

**Route 2: escalation, now on Claude Opus 5.** It sent `ThinkingConfigDisabled` with `OutputConfig.Effort.MAX`. Opus 5 does allow disabling, but only up to `HIGH`; `XHIGH` and `MAX` fail. The team could lower the effort or stop disabling, and chose the second. With `.thinking(...)` omitted, Opus 5 runs adaptive thinking, where Claude chooses when and how much to think. On Opus 4.8 and Opus 4.7, the same omission had meant no thinking.

**Route 3: summaries, moved from Opus 4.6 to Opus 4.7.** It sent this:

```java
.thinking(ThinkingConfigEnabled.builder().budgetTokens(8000).build())
```

The fixed budget was already deprecated on Opus 4.6, as it is on Sonnet 4.6. It is removed on Opus 4.7+, Sonnet 5+ and Fable / Mythos 5, 5.1 and 5.2, hence the 400. The replacement:

```java
.thinking(ThinkingConfigAdaptive.builder().build())
```

**Follow-up.** The service now stores each thinking configuration alongside the model it targets.